"Tool or teammate?" is an exercise in the Claude Academy course Building Effective Human-Agent Teams. It uses three questions to judge whether an AI tool is a personal tool or closer to a teammate. Does the tool act under its own name and sign-in, or under the user's? Does it remember the team's goals between conversations, or start fresh each time? Can it read what the team writes in shared spaces, or only what a user pastes in?